A business school student is preparing a class presentation on why software companies give their own staff an AI assistant, and she wants one named example with clearly stated goals. GitLab fits. Anthropic's Claude Enterprise case study on GitLab lists it as a medium-sized software company in North America and describes it as the leading AI-powered DevSecOps platform, a term that joins development, security and operations.

GitLab adopted Claude for Work, the Claude Enterprise plan, with three aims that she can put on a slide: empowering teams to create high-quality content, gaining deeper data insights, and accelerating sales cycles. She should credit the word "leading" to Anthropic's case study, since the description comes from there.